Suspicious instructions inside a returned screenshot trigger a check: Claude is steered to confirm the developer actually issued them before acting. Not every deployment benefits, for instance one without a human in the loop, and support at support.claude.com can turn the check off on request. Precautions like a minimally privileged virtual machine still matter with it active. This extra defense consists of Anthropic's prompt injection classifiers, which automatically scan computer use tool output.